**Tier 1 MCP SDK betas have to include every extension and experimental feature, right? And lower tiers just sit the beta out?**

Both assumptions are off. Under SEP-3398, the Model Context Protocol (MCP) process proposal accepted on 2026-10-14, the SDK beta milestone falls 1.5 months before a specification release and covers the features that the MCP SDK tiering policy requires. It does not make experimental features or extensions mandatory for Tier 1 SDKs, so the milestone gives you no guarantee that a Tier 1 beta includes them. SDKs outside Tier 1 are encouraged to join the beta milestone, and they continue to follow their existing tier commitments.